**`cowork`, `claude_code`, `claude_science` and `claude_in_chrome`**

These four strings are `product_surface` values on Compliance API local sessions, the Claude Enterprise sessions that run on users' machines.

| Value | Product |
| --- | --- |
| `cowork` | Cowork in Claude Desktop on the user's machine |
| `claude_code` | Claude Code |
| `claude_science` | Claude Science |
| `claude_in_chrome` | The built-in chat in the Claude in Chrome browser extension |

The field is a string or `null`, and `null` means that the product was not recorded. Values starting with `office_agents` cover the Microsoft 365 and Google add-ins.